An `invalid_request_error` when mounting a GitHub repository in a Claude Managed Agents session (beta) can mean that the repository address has the wrong shape. SSH URLs are rejected, and so is an address such as `https://github.com/org/repo.git`, because of its suffix. Rewrite it as `https://github.com/org/repo`, following the pattern `https://github.com/<owner>/<repo>`, and place it in the `url` field of the `github_repository` resource.